**Why a privacy review does not replace an AI impact assessment**

Lawful handling of personal data and responsible design and deployment of an AI system are different questions. The first is the subject of a privacy impact assessment, or PIA, and the second is the subject of an AI impact assessment, or AIA. Neither stands in for the other, and both frequently have to run at the same time. This distinction is drawn by the `aia-generation` skill of the ai-governance-legal plugin in anthropics/claude-for-legal.